Nadia, an IT administrator, distributes policy to her developers centrally, and they launch Claude Code with extra configuration files of their own. She wonders whether Claude could rewrite the files that govern its session as if they were ordinary code.

Claude Code treats them as protected paths, which have a separate write rule in each permission mode. Two groups matter to her:

- `remote-settings.json`, the stored copy of the organization's server-managed settings, along with the signature, sync and consent files kept with it, in `~/.claude` or the directory `CLAUDE_CONFIG_DIR` points to
- Any file passed to `--settings`, `--mcp-config` or `--agents` when the session started

Writes prompt in `default` and `acceptEdits`, go to the classifier in `auto`, and are denied in `dontAsk`. `bypassPermissions` allows them. Nadia can block that mode by setting `permissions.disableBypassPermissionsMode` to `"disable"` in managed settings.